`CLAUDE_CODE_DISABLE_LOOPED_CROSS_CERT_DROP` changes how Claude Code treats certain certificates from the system store. Claude Code drops cross-certificates in that store that certify each other in a loop. With this environment variable set to `1`, it stops dropping them, which helps when a server's private CA (certificate authority) needs one of those cross-certificates. The variable requires Claude Code v2.1.316 or later.

```bash
export CLAUDE_CODE_DISABLE_LOOPED_CROSS_CERT_DROP=1
claude
```